A solutions architect is designing an internal assistant for a consulting firm. He wants to add know-how piece by piece, without writing a fixed sequence of steps for every kind of request, and he needs a pattern to follow.

OffDeal's approach offers one. The AI-native investment bank no longer hardcodes each workflow. Anthropic's case study explains that the team instead builds modular capabilities it calls "skills": self-contained instructions that Archie, OffDeal's general-purpose agent on the Claude Agent SDK, can combine and apply flexibly. Examples include a buyer sourcing skill, which encodes how an experienced banker finds potential acquirers, and a skill for branded presentations. The design addresses an earlier problem that CEO Ori Eldarov described: when OffDeal had to define the best solution in advance, problems outside the predefined instructions were handled very poorly.